**Q: If I give the Claude for Microsoft 365 add-in to just a few people at first, will I have to redeploy it when we roll it out to everyone?**

No. You can change the assignment later without redeploying, and starting small is the recommended rollout: assign the add-in to a pilot group in the Microsoft 365 Admin Center, confirm that it works, then widen the assignment. Watch for one extra step when you add people. If the enterprise application requires assignment, assign the new users there too, in addition to the add-in assignment.